`anthropicGoogleCloud` is a value for Claude Desktop's `inferenceProvider` setting, and it chooses Claude Models on Google Cloud (Anthropic managed) as the inference provider. Organizations use it when they run Claude Desktop on third-party (3P), which routes model inference through a provider they configure. Anthropic listed the value in its changelog on December 10, 2026, with availability starting in Claude Desktop version 19.9903.0.